If an object shifts position when you meant to change slides in Claude Slides, the object was selected, and the arrow keys acted on it. Press Escape before navigating so that nothing is selected. In that state, Right arrow or Page Down advances one slide, and Left arrow or Page Up steps back one. People using a screen reader hear the number and title of the slide they arrive at.